`traces.endpoint_url`, the optional full traces URL on a Claude API telemetry destination (beta), treats `null` according to the operation. On create, `null` means the same as omitting the field. On update, `null` removes the URL, and the API goes back to posting traces to the destination's `endpoint_url` with `/v1/traces` appended. An update that changes this URL and nothing else keeps the registered headers.

```json
{"traces": {"endpoint_url": null}}
```